**Where do OAuth credentials go for a protected MCP server, and who renews them when they expire?**

They go in `authorization_token`, and renewal is your job. The MCP connector (beta) on the Claude Messages API takes an access token in that field of the Model Context Protocol (MCP) server definition:

```json
{
  "mcp_servers": [
    {
      "type": "url",
      "url": "https://example-server.modelcontextprotocol.io/sse",
      "name": "authenticated-server",
      "authorization_token": "YOUR_ACCESS_TOKEN_HERE"
    }
  ]
}
```

The field expects a token you already hold. Your application completes the OAuth flow before it calls the API, and it refreshes the token as needed. Whenever you obtain a fresh token, put it in `authorization_token` on the requests that follow.